Streaming rows into a BigQuery table over REST is not a transactional operation, and problems are reported row by row in `insertErrors`. The payload is a `rows` array in which every item carries its column values under `json`, for example:

```json
{"rows":[{"insertId":"dedupe-key","json":{"col":"val"}}]}
```

That body goes to `POST /projects/{p}/datasets/{d}/tables/{t}/insertAll`, with project, dataset and table filled in. The bigquery plugin's bigquery-api skill (anthropics/claude-tag-plugins) labels this endpoint the streaming insert.